`mcpFileDownloadsEnabled` in Claude Desktop on 3P lets Claude save files that managed `http` MCP servers offer for download, but it doesn't govern every saved file. Some tools put a file inside their result, as with a Google Drive download or a Gmail attachment. Claude saves such a file even where the key is off, and it asks no separate question about the file. The control for these files is the server entry's `toolPolicy`, where an administrator sets the tool to `ask` or `blocked`.